# Study lesson: git in Claude Code 2.1.283

Claude Code 2.1.283 (September 25, 2026) changed git-related behavior in three places.

**Version requirement.** `claude plugin eval` was changed to require git 2.31 or later when git is installed. A run on an older git is refused, with a message that names the version.

**Uncommitted work.** The dialog that launches `/ultrareview` was reworded to say that a review of a local branch may upload uncommitted changes to tracked files.

**Self-hosted runner.** The git used by the runner's lifecycle hooks was changed to skip a repository's Git LFS `pre-push` hook, to ignore a writable system `core.hooksPath`, and to leave commits unsigned without `--configure-git`. The handling of `GIT_SSL_CAINFO` and `GIT_SSL_NO_VERIFY` also changed under Anthropic-managed git, so that the runner's own git always verifies Anthropic's git route.

## Exercises

1. A laptop has git 2.30 installed. What happens when `claude plugin eval` runs?
2. Commits made by a self-hosted runner's lifecycle hook arrive unsigned. Which flag is relevant?
3. An operator sets `GIT_SSL_NO_VERIFY` on a runner that uses Anthropic-managed git. Does the runner's own git stop verifying Anthropic's git route?
4. A developer has edited tracked files without committing them and starts `/ultrareview` on the local branch. What does the dialog warn about?

## Answers

1. The run is refused, because 2.30 is older than 2.31.
2. `--configure-git`, since lifecycle hooks' git does not sign commits without it.
3. No. That route is always verified by the runner's own git.
4. It warns that those uncommitted changes to tracked files may be uploaded.